**Q: I opened the connector list in Claude and some entries have a checkmark, some say "Community". Are these all made by Anthropic?**

No. The Claude Connectors Directory is a mixed catalog: it holds connectors built by Anthropic and connectors built by third-party developers. To help you tell them apart, every connector shows how much review Anthropic has given it.

Three labels exist. Verified connectors carry a checkmark, meaning Anthropic tested their tools for quality and compatibility. Community connectors come from third-party developers and were screened by Anthropic before listing, without an in-depth review. Custom connectors are ones you added yourself, which Anthropic hasn't reviewed at all. Check the label before you connect anything.